Getting Zoom recordings into Amazon S3 works differently depending on the product. For Zoom Meetings, the customer waits until recording completes, downloads the files with a webhook server and download code, pays for that download, and uploads them to S3; the Zoom plugin for Claude calls this the Recording Download Pipeline. For Video SDK, and only Video SDK, Zoom can instead write straight to the bucket while recording is underway, with no bandwidth cost and nothing to maintain beyond an S3 bucket and credentials. That direct route is BYOS, Bring Your Own Storage.